**Arrays or role classes: writing Claude API messages in PHP for version `2026-10-21`**

PHP developers can describe a request message either as an array or as an object. In the PHP SDK release for API version `2026-10-21`, arrays need no migration, and they continue to need their `'role'` key. Objects now come in one class per role: `UserMessageParam`, `AssistantMessageParam`, and `SystemMessageParam`.

```php
UserMessageParam::with('Hello, Claude');
```

For beta code, import the `Beta`-prefixed classes from `Anthropic\Beta\Messages`. The non-beta classes are located in `Anthropic\Messages`.